Claude Academy's "AI Fluency for builders" course offers an explanation for why work with AI goes wrong: most AI failures trace back to description, discernment or diligence failures made earlier. Description, Discernment and Diligence are three of the four competencies in the course's 4D Framework, the fourth being Delegation. The claim covers most failures, not all of them, and is listed as a key takeaway of the first lesson.